**Called cancel on a Claude Message Batch, but the response shows zero canceled requests and no results link. Did the call fail?**

That is what a successful cancel response from the Message Batches API can look like. You get back a `message_batch` object such as this one:

```json
{
  "id": "msgbatch_013Zva2CMHLNnXjNJJKqJ2EF",
  "type": "message_batch",
  "processing_status": "canceling",
  "request_counts": {
    "processing": 2,
    "succeeded": 0,
    "errored": 0,
    "canceled": 0,
    "expired": 0
  },
  "ended_at": null,
  "created_at": "2024-09-24T18:37:24.100435Z",
  "expires_at": "2024-09-25T18:37:24.100435Z",
  "cancel_initiated_at": "2024-09-24T18:39:03.114875Z",
  "results_url": null
}
```

The `canceling` status and the `cancel_initiated_at` timestamp show that cancellation has started. It isn't finalized yet, so `ended_at` and `results_url` remain `null`, and `request_counts` lists the two unfinished requests under `processing` while `canceled` stays at 0.